A portfolio manager receives a long company write-up from an assistant and wants to jump straight to the part about rivals without reading the whole thing. If the write-up came from Task 1 (Company Research) of the initiating-coverage skill in Anthropic's financial-services repository, the order is fixed. The nine sections run as follows:

1. Company Overview
2. Company History
3. Management Team
4. Products & Services
5. Customers & Go-to-Market
6. Industry Overview
7. Competitive Landscape
8. Market Opportunity (TAM)
9. Risk Assessment

Rivals are covered in section 7, right after the industry overview and before the market opportunity. TAM stands for total addressable market. The report moves from the company itself through its industry and competitors, and it finishes with risks. The same list appears as the report's table of contents.